**Q: I work in purchasing. If Claude for Manufacturing builds an RFQ package for new suppliers, can it include what we currently pay or a price we're aiming for?**

Neither is allowed. The plugin's outbound document check, which reviews the delimited sendable block before it goes out, rejects any unit price, PO number or total taken from the plant's purchase-order history. The plugin's reasoning is that what the plant pays its current source is the one number a competing supplier most wants. A target price also gets a supplier RFQ (request for quotation) package rejected, and so does any other supplier's name.

The check covers customer names too: a sendable block fails if it names any customer other than the addressee.